**Handoff memo: the batching reminder in our file-audit agent**

You are inheriting an agent on Claude Opus 5.6 that reads repository files through tools, using the Claude Messages API. One piece of the harness needs explaining before you change it.

After the `user` message that carries a round's `tool_result` blocks, the harness appends this system message:

```json
{
  "role": "system",
  "clear_at": "next_user_message",
  "content": "First privately list what you need next; then request every item that doesn't depend on another's result in this one response."
}
```

Its job is to encourage the model to ask for independent tool calls together in one response. The `clear_at` value makes it a turn-scoped system message, a beta feature that needs the `mid-conversation-system-clear-at-2026-08-21` header. Such a message reaches the model only while no user message follows it. A per-turn reminder in a tool loop, like this one, is the main purpose of the feature.

When you dump the history, you will find many copies of the same text. Leave all of them. Only copies positioned after the most recent user message reach the model, so the reminder does not accumulate in what it reads. Keeping the earlier messages unchanged buys two things: the prompt cache continues to match, and on models with preserved thinking the later thinking blocks remain valid.

The routine is therefore one action. Whenever the model should see the reminder, add a fresh copy after the newest `tool_result` message and touch nothing earlier.

One caution applies if the agent is ever switched to Claude Sonnet 5.5. That model might ignore a reminder that comes after every tool result, so on Claude Sonnet 5.5 the harness should send the reminder less often.